The Claude Desktop device keys for desktop extensions are `isDesktopExtensionEnabled`, `isDesktopExtensionDirectoryEnabled`, `isDesktopExtensionSignatureRequired` and `developerModeEnabled`. Each is a setting that a device management tool installs on a computer. While none of the four is set on a computer that signs in to claude.ai, the organization settings decide which desktop extensions (local MCP servers packaged as `.mcpb` files) members can install there, and unsigned extensions are allowed.